A `409` from the Claude Enterprise Plugins API may carry `plugin_name_taken`, `skill_name_taken` or `scan_pending`. A `400` may carry `scan_failed`, `cmek_key_disabled`, `cmek_key_network_blocked` or `unsupported_charset`. For `403` the defined code is `sandbox_egress_restricted`, and for `503` it is `registration_pending`. These values separate causes that share a status, and they arrive in `error.details.error_code`. The list can grow, so fall back to status-based handling for any unfamiliar value.